Hannah, a student writing a lookup table for keyboard input in a course project, notices "Escape" in one log line and "escape" in another. She wants to know whether the Claude API treats these as different, and which names her table should cover.

They name the same key. In the `key` action of the Claude API beta computer toolset, which presses a key or key-combination, key names are case-insensitive. Common names are supported, like "Return", "Tab", "Escape", "Up", "Down", "Left", "Right", "Home", "End", "Page_Up", "Page_Down", "Delete" and "BackSpace".

```json
{"text": "Page_Down"}
```

The name goes in the input's `text` field, as above. Hannah lowercases each name before looking it up, since capitalization carries no meaning here. She keeps the spellings intact, including the underscore in "Page_Up" and "Page_Down". The list is given as common names, so she leaves room for others.